**Most of my Claude API output spend seems to be reasoning. Will capping `max_tokens` make the model think less?**

It won't. The model is unaware of `max_tokens`, so a low cap only truncates the response. The control for reasoning length is the effort parameter, `output_config.effort`, on models that expose it. On models where thinking is always on, effort is your main control over thinking spend.

Lower effort trades capability for cost, so test levels against your eval before committing. Use only levels that the model accepts with the `thinking` setting your code sends, because some settings reject the top levels with a 400. Run each level in a separate session, since changing top-level effort mid-session invalidates the prompt cache.